A backend engineer at a freight company is writing a short note for his team about an add-on for Claude Code. His lead has asked a plain question: what kinds of work does it actually cover, and is it one fixed routine or separate pieces?

The add-on is Superpowers, a plugin in the Claude marketplace, and it is built from composable skills, meaning separate pieces that can be combined. The engineer can list five areas in his note. Superpowers has skills for test-driven development, for systematic debugging and for brainstorming. It has a skill for subagent-driven development, and that one comes with code review built in. The fifth area is authoring new skills, so a team is not limited to the ones that ship with the plugin.